**Which `previous_message_id` goes on a retry after an empty compaction?**

My continue request on a message thread (Claude API, threshold compaction beta) returned a `compaction` block with `null` content. To try again, do I point at that response's `id`?

*Answer:* No, keep the `previous_message_id` you already sent and repeat the same request. The API stored nothing from the request that reached the trigger, and continuing from that response's `id` returns a 404 error. The retry makes another summary call, which might fail again, for example when the request has `tools`. After `stop_reason` `"refusal"`, it might be refused again, so prefer sending the full conversation without `thread` or writing your own summary. Skip the latter while an async tool call is running.